# Questions about Excel recalculation and Claude for M365

**Which functions should Claude use for conditional sums and counts?**
Ask Claude for M365 for SUMIFS, COUNTIFS, and AVERAGEIFS. Array formulas calculate much more slowly than these three.

**What is the trouble with OFFSET and INDIRECT?**
They recalculate at each recalculation. Ask Claude for direct cell references in their place. For today's date, ask for TODAY in one cell, with the other cells pointing to it.

**Can recalculation be paused while Claude changes many formulas?**
Yes. Excel normally recalculates dependent formulas after every change, so select Calculation Options, Manual on the Formulas tab before asking for large formula changes. When Claude finishes, press F9, ask Claude to verify the formulas, and select Calculation Options, Automatic again.

**Claude has finished, but the numbers look stale. Why?**
If calculation is set to Manual, results remain out of date until F9 is pressed. Verification comes after that recalculation.

**Is Automatic except for Data Tables good enough?**
No. Only data tables are skipped under that option. Ordinary formulas go on recalculating after every change, so choose Manual.

**Does Manual affect other workbooks?**
In Excel on the desktop it covers every open workbook. In Excel on the web it covers only the current one.

**Does Manual stop recalculation completely?**
Saving can recalculate the workbook even in Manual mode.